**Paying for the Claude API through AWS while using Claude Desktop**

An organization may want Anthropic to run the Claude API while the charges go to its AWS account. The offering with that arrangement is called Claude Platform on AWS. Once the organization has a workspace there, it can point Claude Desktop on 3P (Claude Desktop configured for third-party inference) at that workspace. Billing goes through AWS, but the operator is Anthropic, so users' conversations are sent to Anthropic.